Agent Skills exclude no Claude model. The feature, which packages instructions, metadata and optional resources such as scripts and templates for Claude to use when relevant, is available on every model. Supported model IDs include `claude-opus-5-6`, `claude-sonnet-5-6`, `claude-haiku-5-5` and `claude-fable-5-2`. Limits can still come from the hosting platform: on Microsoft Foundry, for instance, Skills apply to Hosted on Anthropic deployments only.